**`Authorization` and `Content-Type` headers on the Zoom PKCE token request**

`Authorization` and `Content-Type` are the two headers set in the server-side token-exchange example of the Zoom plugin's PKCE (Proof Key for Code Exchange) guide, found in Anthropic's knowledge-work-plugins repository. On the request to `https://zoom.us/oauth/token`, `Content-Type` is `application/x-www-form-urlencoded`. `Authorization` uses the Basic scheme and contains the base64 encoding of `ZOOM_CLIENT_ID:ZOOM_CLIENT_SECRET`, with both values read from environment variables.

```javascript
headers: {
  'Authorization': `Basic ${Buffer.from(
    `${process.env.ZOOM_CLIENT_ID}:${process.env.ZOOM_CLIENT_SECRET}`
  ).toString('base64')}`,
  'Content-Type': 'application/x-www-form-urlencoded'
}
```